`--scan` is an option of `prefix_diff.py`, the dependency-free Python 3 helper in the Claude API preserved-thinking migration workflow. It greps a repository for the usual culprits behind broken thinking, meaning code that changes earlier turns, the system prompt or the tool list between requests to a model such as Claude Sonnet 5.5.

```
shared/preserved-thinking-migration/prefix_diff.py --scan
```

Prefix the path with the skill's base directory and run it from the project directory. The scan reads code, while the script's diff reads captured request bodies.